So that successive vendor AI reviews stay consistent, a gap in the team's playbook is meant to be filled when it is found. If a listed term such as data residency has no recorded position, Claude is told to ask the user for three things: a default position, an acceptable fallback and an automatic no. It adds the answers to `~/.claude/plugins/config/claude-for-legal/ai-governance-legal/CLAUDE.md`. The instruction comes from vendor-ai-review, a skill in the ai-governance-legal plugin of Anthropic's claude-for-legal repository.